Developers who want AI assistance while working on SAP Mobile Development Kit (MDK) applications can find a plugin for that purpose in the Claude marketplace. The plugin takes the form of a server for the Model Context Protocol, known as MCP, and it targets MDK application development. Its name in the marketplace is SAP MDK Server.